**Including instructions or a role in a Claude API token count**

Context and instructions for Claude, such as a goal to pursue or a role to take, make up a system prompt. To include one in a request to the Claude API's `POST /v1/messages/count_tokens`, put it at the top level of the body, beside `messages` and `model`. It can be written as an array of TextBlockParam or as a plain string, and it can be omitted. The parameter is called `system`.

```json
{
  "model": "claude-opus-5-5",
  "system": "Today's date is 2024-06-01.",
  "messages": [{"role": "user", "content": "Hello, Claude"}]
}
```